**Q: For `browser_toolset_20260801` in the Anthropic TypeScript SDK, my URL check should return true or false, right? And the SDK cleans up the URL first?**

Neither is correct. `urlPolicy(ctx, url)` returns nothing to allow a `navigate` call and throws `ToolError` to refuse it:

```ts
import { ToolError, type BetaURLPolicy } from '@anthropic-ai/sdk/helpers/beta/toolsets';

const refuseAll: BetaURLPolicy = (_ctx, url) => {
  throw new ToolError(`blocked: ${url} is not on an allowed host`);
};
```

The `url` argument is the string exactly as the model wrote it. It is not trimmed or normalized, and no scheme is added, so your policy has to handle input such as a bare `example.com`. The words `back`, `forward` and `reload` are never put to the policy. The SDK ships no URL policy of its own, and if you leave the option unset, `navigate` is not checked at all.